**Decision guide: choosing an agent in Swagger Contract Testing**

Swagger Contract Testing, a Claude marketplace plugin for PactFlow and Pact contract testing, offers six agents: `bdct-tester`, `pact-coverage`, `pact-generator`, `pact-implementor`, `pact-maintainer` and `pact-reviewer`. The choice depends on the job, and the matches below come from the plugin's listing.

**You need new tests.** Invoke `pact-generator`. Given existing code, an OpenAPI spec or example request/response pairs, it creates Pact consumer tests and provider state handlers.

**You want existing tests checked.** Use `pact-reviewer`, which examines Pact consumer tests and provider verification code. An audit for best practice violations is one of its stated uses.

**You want a complete BDCT flow.** BDCT stands for Bi-Directional Contract Testing. The `bdct-tester` agent drives the flow end-to-end, and generating high-coverage consumer Pact tests is part of that work.

**Your language has no Pact implementation yet.** Turn to `pact-implementor`, which builds a new Pact client library from scratch in any language.

**Your setup needs upkeep.** Call on `pact-maintainer` to audit the health of a PactFlow workspace, fix failing verifications, clean up stale branches or old versions, or update consumer tests.

**You want to measure coverage.** The `pact-coverage` agent runs Pact consumer coverage.

**You are raising a Pact topic in general.** The `pactflow` skill, which is a skill and not an agent, is the expert assistant for PactFlow and Pact contract testing. It is meant for any mention of PactFlow, Pact, contract testing, consumer-driven contracts, provider verification or can-i-deploy.